**Telling whether a tool claims a call is read-only**

WebFetch requests a URL, and Agent starts a subagent that runs tools of its own, but both describe their calls as read-only. That shows why a tool's self-report is not enough grounds for a Claude Code mod to approve a call. The report is visible in `tool.check` hooks on Claude Code v2.1.304 or later, set to `true` for calls reported as read-only and missing altogether (never `false`) for the rest. The field is `e.isReadOnly`.